**Q: Old captures have `temperature` tuned and `tool_choice` forced to one tool. Will that skew my prefix-break numbers on Claude Fable 5.2?**

It blocks the measurement. Claude Fable 5.2 rejects those request shapes before the preserved-thinking check runs, so you never learn whether the replayed `thinking` blocks match their history. A request captured on an older model can be rejected for any of these:

- `thinking.type` set to `enabled` or `disabled`
- `tool_choice` forced to `any` or `tool`
- non-default `temperature`, `top_p` or `top_k`
- an assistant prefill as the last message

Go through the captures first, list every such shape, and convert them before measuring prefix breaks (edits to the system prompt, tools or earlier messages that invalidate later thinking blocks).